**Q: Surely Claude Code's privacy mod only spots my email when it's written out literally. A script using `$GIT_AUTHOR_EMAIL` would slip past?**

Not if a word that declares who is calling, such as `User-Agent`, is on the same line. The mod's `COMPUTED_ADDRESS` list counts as the address in that case. It covers `git config user.email` in its usual spellings, unless it is given a value to set; `$GIT_AUTHOR_EMAIL` and `$GIT_COMMITTER_EMAIL`; and the names of two variables that can hold the address in a cloud session, `CLAUDE_CODE_USER_EMAIL` and `CCR_SESSION_ACCOUNT_EMAIL`, however the line reads them. The scope differs from the literal case: a computed address needs the word on its own line, while the account's address itself counts with such a word anywhere in the text.